**Finding an earlier phrase in a fullscreen Claude Code session**

Suppose you remember an error message from earlier in a Claude Code conversation and want to locate it while using fullscreen rendering, the CLI's research-preview display mode. Switch to transcript mode with `Ctrl+o`, press `/`, and type part of the message. If you change your mind, `Esc` abandons the search and restores where you were scrolled. Otherwise confirm with `Enter`, then step forward through the hits with lowercase `n` and backward with uppercase `N`; those two keys work once the search bar has been closed.